Marek is reorganizing a messy data-analysis repository: new folders, notebooks moved around, stale exports deleted. He assumes that letting Claude edit files freely won't help, since moving and deleting are shell commands.

Claude Code's `acceptEdits` permission mode covers more than file edits. On his computer, it also auto-approves seven filesystem Bash commands: `mkdir`, `touch`, `rm`, `rmdir`, `mv`, `cp`, and `sed`. The approval reaches only paths inside his working directory or `additionalDirectories`, the same scope that applies to edits.

A command such as `mv old_report.ipynb notebooks/` inside the repository therefore runs without a prompt. Marek should still expect to be asked in some cases. Writes to protected paths can prompt, and so can `rm` and `rmdir` commands that Claude Code recognizes as critical-path removals.